**Q: In a group, people can just @-mention the assistant and the Claude Code iMessage plugin picks up the highlighted name, right?**

No. iMessage has no structured @mentions. The `@Name` highlight in group chats is presentational styling, and nothing in the Messages database, `chat.db`, marks it as a mention. With the plugin's default of `requireMention: true`, the only trigger is a match against `mentionPatterns`, a list of regular expressions. Set at least one pattern before opting a group in, or no message will ever match:

```
/imessage:access set mentionPatterns '["^claude\\b", "@assistant"]'
```